Brakes, drivetrains, wheel truing and e-bike batteries all share one 720-line file in a bicycle workshop's assistant. A mechanic asking Claude about a squeaky brake pulls the battery material into context as well.

This file is the `SKILL.md` of an Agent Skill, and its body should stay under 500 lines for optimal performance. Past that point, the content gets split into separate files using progressive disclosure, meaning that Claude loads only what a task requires. The developer keeps an overview in `SKILL.md` and points from it straight to `reference/brakes.md`, `reference/drivetrain.md`, `reference/wheels.md` and `reference/batteries.md`.

Those references should be one level deep, so he doesn't send Claude through `brakes.md` to discover yet another file. With this layout, a brake question leads Claude to read the overview and the brake file, while the remaining files consume no context tokens until they are read.